**Claude Code 2.1.41: nested session guard and Windows ARM64 binary**

Claude Code 2.1.41, dated February 13, 2026, included two additions that concern how and where the program starts. One was a guard against launching Claude Code inside another Claude Code session. The other was native binary support for Windows ARM64, a platform identified as win32-arm64.